About 12K tokens of underwriting manual, taken from `assets/policy_manual.md`, are embedded in full in the example agent of the Claude Cookbook guide "Cost Optimization on the Claude API." The same text also tells the agent what persona to adopt and what shape its responses should take. All three elements live in one place: the system prompt of the claims adjuster agent built for Acme Insurance, a fictional auto insurer.